"Send documents for secure, legally binding e-signatures" and "Sign and complete documents from any device" are two key features claimed on one Claude marketplace page. Together they cover the sending step and the signing step: a document goes out for signature, and the signer can finish it on any device. The page making these claims is the listing for Jotform Sign.